To reach a customer's experiments, notebooks, and structured records on the Benchling R&D platform, Claude uses a remote connector. Claude's support for remote connectors is the underlying capability that the Benchling integration depends on. Accordingly, the integration is set up from Claude's Connectors settings, where the Benchling connector is added or connected.